**Memo to a product owner: reading the two latency results**

Our measured latency search on the Claude API workload is complete, and the report gives two results where you may have expected one. Here is how they were picked.

We compared configurations, each a setting of model, effort and thinking, carrying a set of other changes. Before speed was considered, each had to be eligible. That took three things: clearing the quality bar on our eval, holding the limit on the second wait (a wait besides the one we are shortening) where such a limit was set, and staying within the cost limit per task that you agreed. That per-task limit is separate from the budget we spent on measuring.

From the eligible group we took the fastest on the chosen wait twice:

- **Result 1** is the fastest among those costing no more per task than the baseline, which is what we run today. It shows what the changes deliver without added money.
- **Result 2** is the fastest among all eligible configurations.

The distance between them is what the extra dollars buy, so that gap is the figure to weigh when deciding whether paying more per task is worthwhile. Each result lists the configurations tied with it and, where a target was given, says whether it meets that target.

One configuration can fill both places, and a report says so when that happens. It is certain to happen whenever the cost limit is no higher than today's cost, because every eligible configuration then already costs no more than the baseline.

The report recommends one result and states what would change that recommendation. The decision is yours, and you may pick a different configuration from the table.